**Once a variant beats the baseline nearly every time, you swap it in as the new baseline, right?**

Add it, but don't swap. In a pairwise eval of a Claude app, a judge compares fresh outputs with a frozen reference, a set of baseline outputs saved to disk once. When a variant saturates near 100% against that reference, the win rate stops discriminating between further variants.

The fix is to freeze the saturating variant's outputs as a second reference. From then on, carry two win-rate columns forward: one against the original reference and one against the new one. The original reference stays in place and keeps its column; it should not be replaced.